Amara handles capacity planning for a tutoring startup. Its Claude requests lean heavily on cached course material, and she wants to know whether reading that material back counts against the company-wide ceiling on input.

Usually it does not. In the Claude API, on current models an organization's input-token limit usually has the type `input_tokens_per_minute_cache_aware`, and that rate limiter type does not count cache reads. The other input type, `input_tokens_per_minute`, counts every input token, including those read from the cache.

Two qualifiers matter for her plan: the statement applies to current models, and it says "usually," not always. It also describes the organization's limit only. A workspace can carry its own limit of either type, and that one applies alongside the organization's limit.